**video_mgmt_playlists scopes**

The `video_mgmt_playlists` family of Zoom classic OAuth scopes splits into read and write. `video_mgmt_playlists:read` and `video_mgmt_playlists:read:admin` ("View playlists") cover List playlists and List playlist videos. `video_mgmt_playlists:write` and `video_mgmt_playlists:write:admin` ("Manage playlists") cover Create a playlist, Update playlist, Delete playlist, Add playlist videos and Delete playlist videos. This mapping comes from the classic scopes reference in the Zoom plugin of Anthropic's `knowledge-work-plugins` repository.